**Header says don't retry, recovery advice says check and resend. Which wins?**

*Confused. My failed upload to the Claude Platform Plugins API came back as a 500 with `x-should-retry: false`, but a colleague says to go through the usual recovery anyway.*

Your colleague is right, and the two don't conflict. Here `x-should-retry: false` only warns against repeating the request without a check. The stored-upload checks still apply. For Create a version, list the versions newer than your recorded `latest_version_id` and resend if none is yours. For Create a plugin, resend the create, since its response is the check. One case differs: if a repeated upload returns `registration_pending` again with the header set to `false`, stop and contact support with the `request_id`.